At a software company, the sales director's customer count and the product manager's customer count never match. One is counting companies that pay, the other is counting people who log in.

The data-context-extractor skill in Anthropic's Data Analyst plugin treats this problem, entity disambiguation, as "Critical" among its core questions. Entity disambiguation means pinning down exactly what a business word refers to. The skill has Claude ask: "When people here say 'user' or 'customer', what exactly do they mean? Are there different types?" In the reply, Claude is to listen for multiple entity types, such as user vs account vs organization; for the relationships between them, whether 1:1, 1:many or many:many; and for the ID fields that link them together. In the skill that gets generated, entity definitions and relationships go in `references/entities.md`.